**Q: My understanding is that the Solve Intelligence plugin for Claude only searches patents. Is that correct?**

No, its search is wider than that. According to the plugin's listing in the Claude marketplace, Solve Intelligence lets users search across four groups of material: patent and non-patent literature, legal texts and case law, SEP technical standards, and the open web. Patents are therefore only part of the first group. Someone researching an invention in Claude could, by the listing's account, look through published patents, turn to literature that is not a patent, check case law or a technical standard, and also search the open web through the same plugin.